Refusal fallback means sending a request to another model after a safety classifier declines it with `stop_reason: "refusal"`. In an application built on the Claude API, fallback has to cover every request path. Retry handlers, background workers, subagents, and model calls made inside your tools each need a fallback of their own. Setting it up for the main user-facing call alone leaves those four kinds of path without coverage.